When a teammate should look at one failed tool call in a long Claude Managed Agents (beta) session, a URL can take them straight to it. The teammate needs to be a Developer or Admin, since the Claude Console's session viewer admits only those roles. Take the session's Console URL and add the event's ID at the end in the form `?event={event_id}`, and the session opens at that event.